The fresh-context evaluator is one of three quality-loop primitives in anthropics/cwc-long-running-agents, Anthropic's repository of example harness pieces for long-running Claude agents. It is a separate subagent, defined in `agents/evaluator.md`, that has no Write/Edit tools. After each feature, the user or a wrapper script invokes it. It reviews the diff and the screenshots from a context window that never saw the build, then returns `PASS` or `NEEDS_WORK` with specific findings. The README gives the principle behind it in one line: "The builder shouldn't grade its own work."